The Scientific Problem Selection skill, part of the anthropics/life-sciences marketplace for Claude Code, helps researchers in four areas according to its README entry: project ideation, risk assessment, troubleshooting stuck projects and strategic scientific planning. Four use cases are listed for it. They are pitching and refining new research ideas, evaluating project risks and feasibility, navigating decision trees in active projects, and strategic research planning and problem choice.